**Returning a reviewer's decision to a waiting agent**

Once a person has ruled on an escalation, the idle Claude Managed Agents session needs that ruling before the agent can go on. The server serializes the decision with `json.dumps`, places it in a text block, and references the ID of the agent's pending custom tool call. Moving from a streaming loop to webhooks changes only how the server discovers the work, not this reply. In the Python SDK the reply goes through `client.beta.sessions.events.send` as an event of type `user.custom_tool_result`.

```python
import json

# client = Anthropic(); the IDs and decision come from your review UI
reply = {
    "type": "user.custom_tool_result",
    "custom_tool_use_id": custom_tool_use_id,
    "content": [{"type": "text", "text": json.dumps({"human_decision": decision})}],
}
client.beta.sessions.events.send(session_id=session_id, events=[reply])
```